The ChEMBL connector in Claude supports compound optimization and structure-activity relationship (SAR) analysis, where the aim is to improve a lead compound's properties. One sample prompt is "Find structural analogs of imatinib with similarity > 85% and compare their target selectivity profiles". A user can also ask for aspirin's ADMET properties and whether it passes Lipinski's Rule of Five, or request compounds similar to a SMILES structure such as `CC(=O)Oc1ccccc1C(=O)O`.